A freelance consultant typed "Plan my week" into Claude and received an overview covering every meeting and email, when what he cared about was his client calls and a budget proposal.

Claude searches connected calendars and email more effectively when the request gives clear timeframes and priorities. "Plan my week" searches all meetings and emails. "Plan my week, focusing on client meetings and budget proposal items" tells Claude exactly which calendar entries and email threads to prioritize. In the Claude app, with his Outlook calendar and inbox linked through the Microsoft 365 connector, he uses the second wording and adds the dates he means, such as October 21-25.